The settings screen of a language-flashcard app has a "skip the reasoning" switch. When it's on, the backend tells the model not to reason first; when it's off, it grants a fixed token allowance. After a move to Claude Sonnet 5.6, both positions fail with a 400.

On Claude Opus 5.6, Claude Sonnet 5.6 and Claude Opus 5.5, thinking (reasoning before the answer) is always on in the Claude API. `{"type": "disabled"}` returns a 400 at every effort level, and a thinking budget returns a 400 as well. Two forms are valid and equivalent: omit `thinking`, or send `{"type": "adaptive"}`.

The switch can drive `output_config.effort` instead, which controls thinking depth on these models. In the Python SDK, shown on Claude Opus 5.6:

```python
response = client.messages.create(
    model="claude-opus-5-6",
    max_tokens=1024,
    output_config={"effort": "low"},
    messages=[{"role": "user", "content": "Use 'aunque' in a sentence."}]
)
```